The team behind a financial modeling agent has heard that heavy multiagent setups rely on some secret thinking setting, and a developer spends an afternoon guessing at beta headers to unlock it.

The search can stop there. On the Claude API, an orchestration mode (a session switch that has the model fan substantive work out to parallel subagents) runs its requests at an ordinary documented effort value, such as `xhigh`. No hidden level sits above the documented ones. Anthropic's Python example defines its model and effort as constants:

```python
MODEL = "claude-opus-5-6"
EFFORT = "xhigh"
```

The example applies that effort at the top level of every request, and setting it there requires no beta header. The rest of the mode comes from reminders sent as mid-conversation system messages, on models and platforms that support them, and from standing consent written into the orchestration tool's description.